Verifying every answer is the educator's job when a quiz is drafted with AI, along with checking for unintended bias, confusing wording, the wrong level of challenge and possible misreadings. The AI helps phrase question stems clearly and supplies believable incorrect options, called distractors. The target is five to ten questions, easier and harder, across application, short answer and multiple choice formats, each mapped to an objective and given a detailed answer explanation. These guidelines form Option 4, Knowledge Check Quiz, in Lesson 4 of AI Fluency for Educators on Claude Academy.